**Telling your own Skills from Anthropic's**

Fatima administers Claude for an architecture practice. Her inventory screen mixes instruction packages that staff wrote with ones that came from elsewhere, and she has been guessing each one's origin from its label.

In the Claude API, every Skill object has a `source` field. It is an object, and its `type` states where the Skill comes from:

- `"custom"`: authored by the platform user and private to their workspace
- `"anthropic"`: published by Anthropic, shared and read-only
- `"anthropic_example"`: a sample Skill published by Anthropic
- `"plugin"`: resolved from an installed plugin

```json
"source": {
  "type": "custom"
}
```

Fatima groups her screen by `source.type` and marks `"anthropic"` entries as read-only. The value sits one level down, so her code reads `source.type` and does not compare `source` itself to a string.